Speakers of Ukrainian, Turkish, Spanish, Russian, Portuguese, Korean, Japanese, Italian, Hindi, German, or French can say their prompts aloud in Claude for iOS or Claude for Android, with the caveat that support for these languages is in beta. Together with English, which is outside the beta, they form the 12 languages currently available for dictation.